Reusing an agent that was already configured, with its own model, system prompt and tools, is possible inside a dynamic workflow run in Claude Managed Agents (beta). The agent keeps that configuration, just like a roster agent handed work by a coordinator. Confirm first that the agent has no `multiagent` setting of either type, because another agent can neither list nor roster an agent that has one. An eligible agent goes in the session agent's `workflows.predefined_agents` list.